**Plan mode and the Auto mode classifier in Claude Desktop on 3P**

The Auto mode safety classifier also acts in Plan mode, as long as Auto mode is available. It decides shell commands there. From Claude Desktop 20.12914.0 onward, in Code sessions in Plan mode, it additionally decides calls to tools of your MCP servers and built-in connectors that the server marks as read-only. When the classifier allows such a call, Claude uses the tool without asking the user, unless your configuration sets that tool to `ask`.